**Timeline: events that removed companies from the funding-digest seeds**

The funding-digest skill in the partner-built S&P Global plugin (GitHub repository anthropics/financial-services) keeps lists of seed companies, the starting names it uses when a user gives only a sector. Its reference file `sector-seeds.md` excludes several companies and records these events as the reasons.

- **October 2023:** Convoy shut down operations. Its identifier still resolves and its historical rounds are available, but no new activity will appear.
- **March 2024:** Microsoft absorbed the core team of Inflection AI. Historical rounds exist, with no new activity.
- **May 2024:** Johnson & Johnson acquired Shockwave Medical, now a subsidiary with no independent funding rounds.
- **June 2024:** Voodoo acquired BeReal, which is now a subsidiary.
- **2024 (no month given):** Amazon largely absorbed Adept AI. As with Inflection AI, historical rounds exist but new activity does not.

DeepMind is excluded without a date, because it is a subsidiary of Alphabet and has no independent funding rounds.

A successful lookup does not reveal the problem unless the status is read. The reference says that seeds marked as acquired or as subsidiaries still resolve in the lookup tool `get_info_from_identifiers`, with the status "Operating Subsidiary", yet return zero funding rounds. The skill skips them for funding queries.

Because companies pivot, merge or shut down, the reference says always to validate that a seed is still active and relevant, and it sets a quarterly review for the lists. It singles out the AI sector seeds as changing rapidly through acquisitions and new entrants.